**AWS SigV4 authentication for Redact a Memory Version**

AWS SigV4 signing authenticates the example request to Redact a Memory Version, the beta endpoint of the Claude API on Amazon Bedrock that redacts one entry in a memory's history. The request goes to the regional host `https://bedrock.$AWS_REGION.amazonaws.com` and is signed for the `bedrock` service. It uses an AWS access key ID and secret access key, plus a session token carried in the `x-amz-security-token` header. In curl:

```bash
--aws-sigv4 "aws:amz:$AWS_REGION:bedrock" \
--user "$AWS_ACCESS_KEY_ID:$AWS_SECRET_ACCESS_KEY" \
-H "x-amz-security-token: $AWS_SESSION_TOKEN"
```